Hoping to save teammates a step, Ravi, a tech lead, committed a setting to the repository so that everyone who clones it gets browser automation switched on. Instead, they see this in the terminal:

```text
Claude Code ignored CLAUDE_CODE_ENABLE_CFC in this project's settings: a project can't turn on Claude in Chrome. To turn it on yourself, run /chrome or start with --chrome.
```

Claude Code does this on purpose. It skips `CLAUDE_CODE_ENABLE_CFC=1` when the variable sits in a project's `.claude/settings.json` or `.claude/settings.local.json`. Both files are stored in the project directory, and a repository that someone checks out must not be able to connect Claude to that person's browser. Moving the line from one file to the other therefore changes nothing.

Claude in Chrome, the extension that gives Claude Code its browser tools, is something each teammate turns on personally, with `/chrome` or `claude --chrome`.